**Which accumulator goes with a beta stream in the Claude PHP SDK?**

*Q: Part of our codebase streams through `$client->messages` and another part through `$client->beta->messages`. We build the final message with `MessageAccumulator::forMessages()`. Should the beta code path use that too?*

The beta path has its own factory method. `MessageAccumulator`, the Claude PHP SDK class that assembles a complete message from stream events, offers one method per API surface. Choose `forMessages()` when the stream comes from `$client->messages`, and `forBetaMessages()` when it comes from `$client->beta->messages`:

```php
use Anthropic\Lib\Streaming\MessageAccumulator;

// stream from $client->messages
$accumulator = MessageAccumulator::forMessages();

// stream from $client->beta->messages
$accumulator = MessageAccumulator::forBetaMessages();
```

Both methods are on the same class, so the single `Anthropic\Lib\Streaming\MessageAccumulator` import covers the two cases.